A customer's own bucket in Enterprise Frontier Safeguards (EFS) carries an inference risk for the platform serving that customer. A customer who holds the bucket and also sends requests might infer text that the platform adds to those requests. That includes the system prompt, tool definitions, and tool results. The risk exists even with no Safety Case, the EFS record that the customer's team reviews. The platform should keep secrets out of that text.